Connecting Claude to MCP servers inside a private network reached general availability for Enterprise accounts, as Anthropic announced in the Claude changelog on claude.com. The changelog entry summarized the release in one line: "Connect Claude to MCP servers inside your private network with MCP tunnels, now generally available on Claude Enterprise." The feature that made the move is called MCP tunnels, and the entry points readers to the MCP tunnels docs to get started.